Two questions settle whether to call the Claude API without an SDK. Does the work itself require raw HTTP requests? Is the codebase in a language that lacks an official SDK? A yes to either one points to raw HTTP, for which Anthropic's examples use cURL. Those examples spell out the Messages API endpoint, `https://api.anthropic.com/v1/messages`, along with the headers and the JSON body, so a developer in an unsupported language can see exactly what a request has to contain.